`Canva brand kit` is a line in the business profile kept by Anthropic's small-business plugin. It is written the first time a skill delivers to Canva: the skill runs `list-brand-kits`, asks the owner once which kit to apply (or none), and records the kit's name and id on that line. On later runs, skills pass the stored id as `brand_kit_id` without asking again.